**Forty turns in, one more tool: what is reprocessed?**

Only the message that introduces the tool, if the conversation was set up correctly. Because the new definition is appended, neither `tools` nor the forty earlier turns change, and the Claude Messages API reads them from the prompt cache. Correct setup means `tools` already contains something that isn't deferred, and a tool search tool is enough. Otherwise the start of the rendered prompt shifts. The appended piece is a system message with a `tool_addition` block wrapping a `tool_definition`, sent with the `inline-tools-2026-09-15` beta header.